Handling appointments, qualifying leads and taking in customer information in a structured way are three purposes for which a business can design WhatsApp Flows. Among the skills in the WhatsApp Business Skills plugin, which Automations.app offers in the Claude marketplace, the one that designs Flows for these purposes is `whatsapp-flows-design`.